"were not applied to this review: branch protection could not be confirmed" is wording that the **Claude Code Review** check run can show about `REVIEW.md`, the file that carries a repository's review instructions. In Claude Code's Code Review it means the review skipped every `REVIEW.md`. Neither the root file nor any subdirectory file contributed instructions to that review of the GitHub pull request.